**Q:** Under the dsar-response skill in claude-for-legal, the deadline only starts once we've confirmed who the requester is, doesn't it?

**A:** Not by default. The "clock-start rule" in the dsar-response skill of Anthropic's privacy-legal plugin says the response clock for a Data Subject Access Request (DSAR) starts on receipt of the request, not on completion of identity verification, unless the applicable regime says otherwise. The skill warns against tacitly tolling (pausing) the clock while verification is pending. Where a regime does use a different trigger, that trigger has to be cited rather than assumed. The acknowledgment template follows the same rule: when it asks a requester to verify identity, it adds, "This does not pause our deadline; we continue to work in parallel."